**Q: What usually goes wrong in enterprise AI pilots?**

A: Anthropic's Enterprise AI Transformation Guide outlines four of the most prevalent obstacles. These are user resistance and adoption gaps, data quality and availability issues, integration complexity with legacy systems, and scope creep, which happens when teams discover additional applications mid-implementation. The guide notes that even well-designed pilots encounter obstacles. Its reason for listing them is preparation: it says that anticipating common challenges and preparing response strategies prevents minor issues from derailing valuable initiatives.